The change ticket at a textile mill's scheduling vendor has one field left: "How was this tested?" The engineer moved the agents to standard containers on dedicated nodes and needs steps that a colleague can repeat.

For a `runc` setup of self-hosted Claude Managed Agents on Kubernetes, the check begins with running a session, so that a sandbox starts and there is a pod to inspect. Two commands follow. One lists the RuntimeClass, the object that selects the runtime and nodes for sandbox pods, and the other lists those pods:

```bash
kubectl get runtimeclass runc
kubectl -n cma get pods -l anthropic.com/role=sandbox \
  -o custom-columns=NAME:.metadata.name,RUNTIME:.spec.runtimeClassName,NODE:.spec.nodeName
```

The engineer can paste the output into the ticket. It should show `runc` as the handler, and the session's pod with `runc` under `RUNTIME` and a sandbox node under `NODE`.